**Generating ZDR eligibility check code with Claude Code**

You can have Claude Code write the check that finds which end customers, meaning the customers your company serves on Claude Platform, qualify for zero data retention (ZDR). Neither customer names nor Anthropic's eligibility list should be pasted into the session. Start by updating Claude Code:

```text
claude update
```

After the update, work in the repository where your requests are built and enter this prompt:

```text
/claude-api customer-zdr-eligibility
```